A C# developer's podcast show-notes tool swaps its system prompt when the host picks a new tone. On Claude Mythos 5.1, the next turn comes back as a 400 error.

The request failed the prefix check, which invalidates a thinking block once the `system`, `tools`, or messages before it have changed. With no behavior chosen, five models answer a failed check with a 400: Claude Fable 5.2, Claude Mythos 5.2, Claude Mythos 5.1, Claude Opus 5.6, and Claude Sonnet 5.6. Message Batches API items are the exception and get no error.

To override the model's default, he sends the beta header `thinking-binding-controls-2026-08-01` and sets `thinking.block_binding.prefix_mismatch_behavior` to `"error"` or `"drop_block"`. The C# and Go SDKs spell the setting `PrefixMismatchBehavior`, while Java and PHP use `prefixMismatchBehavior`. The lasting fix is to leave `system` alone and append the new tone as a `role: "system"` entry in `messages`.